**We access Claude through Claude Platform on AWS. Do I still hit api.anthropic.com to register a customer profile, and does the payload change?**

The URL changes and the payload doesn't. On Claude Platform on AWS, the beta Create User Profile call is a POST to a host that includes your region:

```
https://aws-external-anthropic.$AWS_REGION.api.aws/v1/user_profiles
```

Send the same JSON body as on the direct Claude API, with `name`, `metadata` and the nested `external_user_details` object, along with the same `anthropic-version: 2026-10-21` and `Content-Type: application/json` headers. Authentication differs too: the request is signed with AWS SigV4 using your AWS credentials in place of a bearer API key, and Anthropic's example adds an `anthropic-workspace-id` header.